An auto mode is one example of the autonomous features worth adding to a coding product built on Claude Opus 4.8. Such features are one of three measures that together maximize performance and token efficiency. The other two are setting the effort parameter, which trades intelligence against token spend, to `xhigh` or `high`, and reducing the number of human interactions required from users.